Testing a prompt in the playground is not protected by a zero data retention agreement, even when the same organization's Messages API calls to eligible features are. The playground is part of the Claude Console, and Anthropic's Legacy ZDR (legacy zero data retention, under which prompts and responses are generally not stored at rest after the API response returns) excludes every kind of Claude Console usage.